**Budget about a third more than the file (Inference hooks)**

Roughly 40 MiB is the body size an AI security server can see when a Claude Enterprise organization keeps the default 30 MiB file size limit and sends file content. The request exceeds the upload by about one third, and many servers refuse bodies far smaller than that by default. Requests that leave the file out stay small. The request in question is the Inference hooks file frame, produced by file checks, which are in beta.